**Translating proxy rules into a Managed Agents allowlist**

Engineers who have written proxy or firewall rules tend to carry that syntax into `allowed_domains`, the list of the only hosts that `web_search` or `web_fetch` can reach in Claude Managed Agents (beta header `managed-agents-2026-04-01`). Much of that syntax is refused. An entry is a plain hostname: a registrable domain or a subdomain of one, built from ASCII letters, digits, hyphens, underscores and dots.

| Proxy rule | Outcome | Translation |
| --- | --- | --- |
| `https://example.com` | Scheme rejected | `example.com` |
| `example.com:443` | Port rejected | `example.com` |
| `*.example.com` | Wildcard rejected | `example.com`, which already covers every subdomain |
| `127.1` | IP address rejected | The site's domain name |
| `wiki.internal` | Reserved ending rejected | Drop the rule |

The IP ban covers IPv4, IPv6, bracketed addresses and numeric shorthand. The rejected endings are `.localhost`, `.local`, `.internal`, `.localdomain` and `.invalid`, and `localhost` itself is refused as well. Credentials, whitespace, and labels that start or end with a hyphen also fail. All of this applies to `blocked_domains` in the same way.

One place does keep the `*.` syntax. A cloud environment with `limited` networking has its own `allowed_hosts` list, where an entry matches exactly one host unless it begins with `*.`. Session create and session update compare the tools' `allowed_domains` with that list, and an enabled tool's entry outside `allowed_hosts` produces a 400 error. For example, the tool entry `docs.example.com` fits within `["*.example.com"]` but not within `["example.com"]`.